Security controls and their current results can be fetched for one organization through the Claude Compliance API. The API reference refers to this as getting the organization's security posture. A client fills in `{organization_id}` and sends a GET request to the path that ends in `security_posture`:

```
GET /v1/compliance/organizations/{organization_id}/security_posture
```